A QA engineer keeps finding new functions merged with nothing checking them. She wants a Claude Code agent that fills the gap when someone asks and also when nobody remembers to ask.

The test generation agent template in the plugin-dev plugin's agent triggering guide (anthropics/claude-plugins-official) is meant for generating tests for code that lacks them. Its two scenarios match her two cases: one explicit, where the user asks directly, and one proactive, where the assistant invokes the agent without an ask after writing untested code. She places this section in the agent file's body:

```markdown
## When to invoke

- **Explicit test request.** The user asks for tests covering a specific function, module, or feature. Generate a comprehensive test suite.
- **Proactive coverage after new code.** The assistant has just written new code with no accompanying tests. Generate tests before declaring the task done.
```